A logistics company runs one dispatch agent across several cloud platforms. Its route-planning tool gets a revised schema partway through long sessions, and the team needs to know where the same swap code will work.

The swap is a mid-conversation tool change by value: a `tool_addition` block in a system message, whose `tool` is `{"type": "tool_definition", "definition": {...}}`. It needs the beta header `inline-tools-2026-09-15` and a supported model such as Claude Sonnet 5.6. Four platforms offer it: the Claude API, Claude Platform on AWS, Claude Models on Google Cloud (Anthropic managed) and Microsoft Foundry.

Bedrock Mantle and Vertex have only the other beta header, `mid-conversation-tool-changes-2026-07-01`, which works by reference: it names a tool already declared in `tools[]`. Deployments there can add and remove declared tools but cannot redefine one under the same name.